**Q: Getting `msg_type` 12 from Zoom mid-stream. What is it and do I answer?**

It is a heartbeat, also called a keep-alive request, and your client must respond to it. During a Zoom RTMS stream (Zoom's media streaming over WebSockets), the client answers a `msg_type` 12 message with a `msg_type` 13 message. The Zoom plugin for Claude shows this inside the signaling socket's message handler, where `signalingWs` is the signaling WebSocket and `msg` is the parsed incoming message. The reply echoes the timestamp it received:

```javascript
case 12:  // Keep alive request
  signalingWs.send(JSON.stringify({
    msg_type: 13,
    timestamp: msg.timestamp
  }));
  break;
```